# Troubleshooting: a compiled Rust MCP server and Claude for Desktop

This entry covers a Model Context Protocol (MCP) server written in Rust with the `rmcp` crate, using the weather server from the MCP tutorial for revision 2026-07-28 as the example.

## Symptom: Claude for Desktop shows no MCP UI elements

The app displays these elements only when one or more servers are properly configured. Check the following in order.

**Is the file in the right place?** Claude for Desktop reads its server settings from `claude_desktop_config.json`. Create the file if nothing exists at the location for your platform.

| Platform | Location |
|---|---|
| macOS | `~/Library/Application Support/Claude/claude_desktop_config.json` |
| Linux | `~/.config/Claude/claude_desktop_config.json` |
| Windows | `$env:AppData\Claude\claude_desktop_config.json` |

**Is the entry under the right key?** Servers belong inside `mcpServers`.

**Is `command` an absolute path?** It must be. From the project directory, `pwd` on macOS or Linux prints the path, and `cd` does the same in Windows Command Prompt. A Windows path in JSON needs double backslashes (`\\`) or forward slashes (`/`), plus the `.exe` extension:

```json
"command": "C:\\ABSOLUTE\\PATH\\TO\\PARENT\\FOLDER\\weather\\target\\release\\weather.exe"
```

**Was the app restarted, and is it current?** After each edit, save the file and restart Claude for Desktop. The latest version of the app is available at https://claude.ai/download, and an existing installation should be updated to it.

## Symptom: the server reports the name and version of `rmcp`

The `ServerConfig` returned by the server's `get_info` method has no `server_info` set, so the crate's own identity is reported. Set the field before returning the value:

```rust
let mut info = ServerConfig::default();
info.server_info = Implementation::new("weather", "1.0.0");
```